A freelance web developer has cloned the Hello World example from `anthropics/claude-agent-sdk-demos` and installed the npm packages. She is unsure what else her machine needs before the agent can start, and where any scripts that it writes will end up.

The TypeScript Hello World example for the Claude Agent SDK needs two setup steps. The first puts her Anthropic API key in an environment variable, and the second creates the required folders:

```bash
export ANTHROPIC_API_KEY="your-api-key"
mkdir -p agent/custom_scripts
```

Each folder has a role. The `agent` directory is the working directory in which the Claude agent runs. Its `custom_scripts` subfolder is the only place where JavaScript and TypeScript files may be written. The example enforces that rule with a hook, a function that intercepts tool calls before they execute, so `.js` and `.ts` files cannot be written elsewhere.